**Q: I'm new to administering Claude Enterprise. Approving a member's connector request through the API failed with something about "legal attestation." What does that mean?**

Your organization must accept legal terms each time it enables a connector, and only a signed-in owner can do that. An Admin API key cannot accept them, so while the organization has no Connector for the listing, the Approve Connector Request endpoint (`POST /v1/organizations/connector_requests/{directory_connector_id}/approve`) returns HTTP 400 with `legal_attestation_required` in `error.details.error_code`. The requirement covers any connector, not just the one you tried.

Ask an owner to enable the connector in claude.ai. Doing so approves the Connector Request, the object that gathers members' requests for that directory connector.

The endpoint belongs to the beta Connectors API (header `anthropic-beta: ce-connectors-2026-09-16`), which excludes Claude Console organizations and organizations with HIPAA readiness enabled.